Sessions created with the server API key look different from sessions created through single sign-on when a self-hosted Claude Managed Agents server asks your HTTP callback for an assertion, the signed statement behind a short-lived model gateway token. A single sign-on caller arrives with its `issuer_url` in `issuer` and its own subject in `subject`. The server API key arrives as `{"issuer": "cma", "subject": "server"}`. Under the `oauth_exchange` supplier, both forms are found in the request's `principal` field, which describes the session's creator.